An enterprise account executive has read the prospect's quarterly results twice and still can't tell how to open his pitch. What he lacks is a sense of what the leadership cares about at the moment.

The Strategic Priorities & Management Commentary section of the Sales / Business Development tear sheet addresses this. In the partner-built S&P Global plugin (anthropics/financial-services on GitHub), the reference file says this section is not an earnings recap and must not reuse the bullets from the equity research tear sheet. It extracts 3-5 strategic themes, each with a thematic label, such as "Margin Expansion" or "International Growth", and supporting data points.

Every bullet answers one question: "What does this company care about right now, and what evidence supports it?" The reasoning is that a rep who knows what the CEO is talking about can align the pitch to it.